**I tried to think of `page` as a page number, like `page=2`, for my session browser. How do Next and Back actually work?**

On List Sessions (`GET /v1/sessions`, Managed Agents beta of the Claude API), `page` is not a number. It takes an opaque pagination cursor copied from a previous response. For your Next button, pass that response's `next_page` value; for Back, pass its `prev_page` value, which navigates backward.

```bash
curl "https://api.anthropic.com/v1/sessions?page=page_MjAyNS0wNS0xNFQwMDowMDowMFo=" \
    -H 'anthropic-version: 2026-10-21' \
    -H 'anthropic-beta: managed-agents-2026-04-01' \
    -H "Authorization: Bearer $ANTHROPIC_API_KEY"
```

A null `next_page` means there are no more results, and a null `prev_page` means you are on the first page, so those are the moments to disable the matching button.